**The Academy Enrollment object**

An Academy Enrollment is the object that the Claude API returns from `GET /v1/organizations/academy/enrollments` to show a member's progress in one Claude Academy course. Its fields are `id`, `actor`, `badge_issued_at`, `course_id`, `course_title`, `created_at`, `status`, `type` and `updated_at`. The `type` field is always `"academy_enrollment"`. Reading these objects requires an Admin API key with the `read:academy` scope in a Claude Enterprise organization. Claude Platform (Claude Console) organizations and organizations with HIPAA readiness enabled cannot use the endpoint.